**A firmware step for Cowork on Windows**

Part of getting a Windows fleet ready for Claude Desktop connected to Claude for Government happens in device firmware. Cowork (Claude Desktop's agentic workspace) and Advanced file analysis in Chat share a virtual machine that the app manages, and every device has to be able to start it. The firmware setting to switch on, device by device, is hardware virtualization, which is Intel VT-x or AMD-V on x64 hardware.